**Q: I remember `CLAUDE_CODE_DISABLE_1M_CONTEXT` only affecting certain hard-coded models. Is that still how it works in Claude Code?**

That describes the older behavior. Claude Code 2.1.223, released August 6, 2026, changed the `CLAUDE_CODE_DISABLE_1M_CONTEXT` variable so that it no longer depends on a fixed list of models. It holds every Claude model that has a native 1M context window to 200K. The mechanism is auto-compaction, meaning that Claude Code compacts the conversation automatically to keep the session at that size. The same release added a startup warning for the case where auto-compaction isn't holding the session to 200K, so watch for that message at launch if you depend on the limit.